# Scenario: your second EFS end customer on Amazon Bedrock

Your platform serves Claude through Amazon Bedrock and already runs Enterprise Frontier Safeguards (EFS) for one end customer. A second company, Contoso, signs up. A colleague suggests sending Contoso's traffic through the Bedrock project and user profile that you already have.

That shortcut is ruled out. A project serves a single end customer, and neither a project nor a user profile may be reused for another. The separation lets Anthropic isolate an issue with one end customer from the others. Contoso goes through onboarding from the start, once its S3 bucket and KMS key are chosen or set up.

**Eligibility.** The check works as it does on Claude Platform. Ask for the newest list's ID with the Anthropic Python SDK, download the list to your systems, and look for Contoso in it:

```python
page = client.beta.user_profiles.eligibility_lists.list(
    policy="efs_edc_20261119",
    limit=1,
)
```

**A profile of its own.** The attestation names the list in which you found Contoso, so substitute the ID you just retrieved. The call needs a beta value:

```python
profile = client.beta.user_profiles.create(
    name="Contoso",
    policy_attestations={
        "efs_edc_20261119": {
            "type": "list",
            "eligibility_list_id": "elst_011CZkZEw1jJdr7oATSiWoB2",
        },
    },
    betas=["platform-efs-attestation-2026-11-05"],
)
```

Hold further work until Anthropic has approved this profile.

**A project of its own.** Create it with the `aws_review` retention mode:

```bash
aws bedrock create-project \
  --name contoso \
  --data-retention mode=aws_review \
  --region us-east-1
```

Save the project ID and ARN that AWS returns; linking the project to Contoso's profile uses both.